**`ZoomVideo.createClient()`**

`ZoomVideo.createClient()` is the entry point for the entire Zoom Video SDK for Web, as the video-sdk skill of the partner-built Zoom plugin in Anthropic's knowledge-work-plugins repository describes it. The client it returns is a singleton, meaning that repeated calls hand back the same instance. `ZoomVideo` is the default import from the `@zoom/videosdk` package, and `VideoQuality` is a named import from that package.

```javascript
import ZoomVideo, { VideoQuality } from '@zoom/videosdk';

const client = ZoomVideo.createClient();
```